**Reference card: EFS storage identifiers by Claude SDK**

Platforms that use Enterprise Frontier Safeguards (EFS) with customer-held buckets touch storage in two Admin API operations: listing a customer's registered buckets, which the Admin API calls External Storage, and attaching a bucket to a linked workspace, which is a workspace tied to one customer's user profile. The identifiers differ by language.

**Filtering the bucket list by customer**

| SDK or tool | Filter name |
|---|---|
| C# | `UserProfileIds` |
| CLI | `--user-profile-id` |
| Go | `UserProfileIDs` |
| Java | `.addUserProfileId()` |
| PHP | `userProfileIDs` |
| Python, TypeScript, Ruby | `user_profile_ids` |
| Rust | `.user_profile_ids()` |

Go and C# differ only in the case of one letter, which makes them easy to confuse. The Python call sits in the beta namespace, and its result is read with an ordinary loop:

```python
client = anthropic.Anthropic()

storages = client.beta.organization.external_storage.list(
    user_profile_ids=["uprof_011CZkZCu8hGbp5mYRQgUmz9"],
)

for storage in storages:
    print(storage.id)
```

**Attaching the bucket to an already linked workspace**

| SDK | Safeguards field | Transcripts field |
|---|---|---|
| Base names | `safeguards_storage` | `transcripts_storage` |
| C#, Go | `SafeguardsStorage` | `TranscriptsStorage` |
| Java, PHP | `safeguardsStorage` | `transcriptsStorage` |

Two rules govern this request whatever the spelling. The transcripts field is set to the very bucket given in the safeguards field. The request also turns off Anthropic Human Review, because that change and the bucket attachment are made in a single call rather than one after the other.